Long legal matters can overload a single context window, and some steps of a workflow touch sensitive systems where a firm may want tighter limits on tools. Anthropic's legal industry guide addresses both concerns with subagents, narrowly scoped helpers that Claude delegates to and that have their own context window and tool access. To give a practice area the right helpers from the start, a plugin can include them together with skills and connectors.